With ten minutes before her next meeting, a product manager at an online marketplace doesn't want to type out a long explanation of her employer's business for a legal tool she is setting up.

She doesn't need to. Part 1 of the `cold-start-interview` skill in Anthropic's Product Counsel plugin (`product-legal`, in anthropics/claude-for-legal) offers two shortcuts. She can paste a link to the company website, its "about" page, its Wikipedia article or its latest 10-K, and the skill has Claude extract what it needs. Alternatively she can give a one-sentence version covering what the company sells, to whom, and how, where "how" means direct sales, channel, marketplace or subscription. Either route answers the question of what the company does, which the skill treats as the single most important context.